**Q: I'm new to payments, and I'd like to try my Mercado Pago checkout with test data first. Which part of the Mercado Pago plugin for Claude Code should I be looking at?**

The skill you want is mp-test-setup. According to the Mercado Pago plugin's listing in the Claude marketplace, mp-test-setup covers three things: test users, credentials and test cards. The plugin has one agent that routes to four skills, and testing setup has its own skill among them. Integration wizards belong to mp-integrate, webhook receivers to mp-webhooks, and quality and security checks to mp-review.